Intuition Pump #2, "Identify Technology Limitations", is an ideation prompt in the scientific-problem-selection skill of Anthropic's Bio-Research plugin. It asks what the fundamental limitations of one's technologies are and treats them as opportunities. Microscopy cannot resolve beyond the diffraction limit, which points to super-resolution microscopy. DNA synthesis cannot make complete genomes, which points to assembly methods. Genetic screens have precise input but imprecise output, which points to high-dimensional readouts. Single-gene knockouts are used on complex networks, which points to combinatorial perturbation methods.